Rovo CLI is Atlassian's primary developer AI experience, and Claude powers it, according to Anthropic's case study on Atlassian. It is one of several Rovo offerings in which Atlassian, the company behind Jira and Confluence, uses Claude. The others named in the case study are Rovo Chat, the in-app assistant; Rovo Max, an early-access mode of Rovo Chat; and Rovo Studio, for low code/no code agents and automations.